**Q: I always thought a Claude Code subagent simply copies whatever effort level my session is on. Mine runs on another model and doesn't seem to. Bug?**

That is intended. Claude Code 2.1.317, released November 3, 2026, changed this for subagents and teammates that run on a different model from the main conversation. They began to use that model's saved effort level, or the model's default, instead of the session's effort level. So your assumption describes the behavior before that version. The condition matters: the change was about subagents and teammates whose model differs from the main conversation's model. If such a subagent runs at an effort level you didn't expect, look at the level saved for its model rather than at the session's.